The Levels connector for Claude explains a user's data with material from Levels itself. According to its Claude marketplace listing, under the heading "Grounded answers", explanations of the user's data draw on Levels' own blog and biomarker guides. The data in question includes the glucose, meal and lab information that the connector brings from Levels into Claude.